Beatriz, a product designer, maintains her company's shared colors, type and components. She wants to send that collection to Claude from a Claude Code session, but she runs with telemetry off, and she needs a reason if the attempt doesn't go through.

The command for this is `/design-sync`, which publishes a user's design system to Claude. Claude Code 2.1.334 changed it in two ways. It now says why when a session can't publish the design system, and it publishes with telemetry off too.

On 2.1.334 or later, Beatriz leaves telemetry off and types:

```
/design-sync
```

If her session still can't publish, the command tells her the reason, and she starts from that message when working out what to change.